A small nonprofit's grant-writing agent delegates fact lookups to one helper, and the director's instruction was "keep it cheap." The developer simply omitted any setting for large background jobs, assuming that unmentioned means off.

On the `multiagent_20261001` type in Claude Managed Agents (beta), it means on. Dynamic workflows, which let the agent start server-side runs of many agents in phases, are enabled by default, and every agent in a run uses tokens. Leaving them off takes an explicit `workflows: {"type": "disabled"}`. With the Python SDK, where `lookup` is the stored helper agent:

```python
agent = client.beta.agents.create(
    name="Grant writer",
    model="claude-opus-5-6",
    system="You draft grant applications. Delegate fact lookups to the lookup agent.",
    multiagent={
        "type": "multiagent_20261001",
        "subagents": {"type": "enabled", "predefined_agents": [lookup.id],
                      "inline_agents": {"type": "disabled"}},
        "workflows": {"type": "disabled"},
    },
)
```

Switching to `{"type": "enabled"}` later turns them on, along with a `system` line on when to start a run and a session budget.